`external_key.failed` and `external_key.recovered` don't always reach a handler in alternating pairs. These Claude Platform organization webhook events (beta) report on customer-managed encryption keys, and either one can be missed. As a result, you might receive `external_key.failed` twice in a row, or get `external_key.recovered` without any earlier `external_key.failed`.